**Q: We run an MCP server in production. Do we have to change anything because of the new release cycle?**

No. SEP-3398 (Release Cycle Updates), the Model Context Protocol proposal accepted 2026-10-14, changes only contribution and release processes, such as how proposals are sponsored and reviewed and when specifications are published. It adds no protocol messages, no schema changes and no version-negotiation changes, and it places no new requirements on deployed MCP clients or servers. Existing date-based specification versions remain valid, and protocol versions keep their date-based format under the new cycle.